An account manager quoted a job after confirming machine time and stock, and it still shipped a week late. The parts had to go out to a finisher, and nobody had counted those days.

Outside processing lead time, the wait while a supplier does work on the parts, is the fourth step in the delivery-date check of the quote-build skill in Anthropic's Claude for Manufacturing plugin. According to the skill, it is easy to forget and is often the real constraint on a date. The example it gives is black oxide: at five working days a lot, that is "a week the machines cannot recover." Claude is told to consider it after added work content, existing load and material lead time, and only then to judge whether the requested date survives all four.